An observatory's stargazing app describes whatever object a visitor points a phone at. The director wants each Claude API description finished within three seconds, at today's cost per task and with no loss in quality. Testing shows no change that reaches the target under those terms.

When limits conflict like this, `/claude-api latency-optimize` says plainly that the target can't be met within them. It does the same when little can be gained at all. It then shows what relaxing each limit would buy, for example moving from "No extra cost" to "Up to double today's cost", or from "No drop" to "Allow a quality drop". Each gain is a measured figure where the testing budget allowed it, and is otherwise labeled an estimate.

The workflow never relaxes a limit on its own. Whether the app may cost more or score lower is the user's decision.